The new checkout flow went live last month, and an engineering manager is asked whether the project can be marked complete, although the earlier version still sits in the codebase. Tanay Tandon, CEO and founder of Commure, gave a test for this in "The Claude Code guide for startups" (August 20, 2026): "A rebuild isn't done when the new path ships. It's done when the old path is gone." By that standard the checkout project remains open. Tandon also explained why old code lingers. Teardown, the removal of the replaced path, used to always lose the prioritization fight because it is tedious and ships no features. He said that at Commure an engineer now hands such removal work to a Claude skill and reviews what comes back.